**How to write `card_markdown` under the trial_checklist_condense prompt**

These steps follow the instructions that the Clinical Trial Forecast skill, in Anthropic's life-sciences GitHub repository, gives Claude in `trial_checklist_condense.md` for producing a trial card, the short summary of one clinical trial.

1. Draw only on the trial's item files and its registry summary. Facts beyond those files must not be invented, and citations stay exactly as they appear there.
2. Begin with the bold heading in the form `**NCT / acronym — asset (mechanism), sponsor**`.
3. Add the phase and status, then N, the number of participants.
4. Describe the design, naming the comparator and background therapy, and then the population.
5. State the primary endpoint together with its timepoint, written as `primary endpoint@timepoint`.
6. Report the headline results for each arm. Use responder n/N or mean±SD (standard deviation), and give the placebo-adjusted difference with its confidence interval. The alternative to results in this field is the expected readout.
7. Say whether the primary endpoint was met.
8. List the sites and countries, followed by notes on data quality and the estimand.
9. Close with why the trial matters for the report goal, which the template fills in through `why it matters for: {{goal}}`.
10. Check the length. The card may not exceed 250 words.

Within that limit, the prompt asks for the card to be packed with numbers. Its stated reason is that trial cards are what later agents search.